**Diagnosing a coding turn that stops early**

A Go service runs Claude Opus 5.6 as a coding agent, and its longest turns end before the work is done. One cause to check is the token limit, since the model's thinking uses it up whether or not the application receives that thinking. Anything below the 128,000 recommended for agentic coding can truncate a long turn. The field is `MaxTokens` in Go and C#, `maxTokens` in Java and PHP, and `max_tokens` in the Claude API's own naming.